# Reading a personal Claude Code settings file

Claude Code stores configuration as JSON, and Anthropic offers sample files for three readers: a developer using `~/.claude/settings.json`, a team committing `.claude/settings.json` to its repository, and an organization deploying `managed-settings.json`. A sample illustrates what such a file could look like. It is something to borrow from and is not a baseline that Anthropic recommends. The excerpt below comes from the developer's sample.

```json
{
  "editorMode": "vim",
  "theme": "light-daltonized",
  "spinnerTipsEnabled": false,
  "permissions": {
    "allow": ["Read(~/.zshrc)"]
  },
  "autoUpdatesChannel": "stable",
  "cleanupPeriodDays": 20
}
```

Three of these keys concern the interface. A developer who prefers Vim keybindings in the prompt sets `editorMode` to `vim`. Someone who wants a light theme that is colorblind-friendly chooses `light-daltonized`. The rotating tips beneath the spinner disappear when `spinnerTipsEnabled` is `false`.

The `permissions` block serves a different purpose. Its `allow` list names actions that are approved in advance. Here the single entry, `Read(~/.zshrc)`, removes the prompt for one file read, so Claude Code can open the user's `.zshrc` without asking.

The last two keys handle upkeep. To receive updates from the stable channel, the developer sets `autoUpdatesChannel` to `stable`. To limit how long local history is kept, the developer sets `cleanupPeriodDays`. At `20`, Claude Code deletes session transcripts, along with other local session data, once they are more than 20 days old.